A translation agency's review bot reads Cowork transcripts and is supposed to email feedback to whoever ran each session, yet the recipient field is blank every time. The bot pulls the address from the Compliance API messages response, which is the wrong place to look. For local sessions (those that run on users' machines in a Claude Enterprise organization), the messages endpoint does not resolve email addresses, so `session.user.email_address` is always `null` there. That `null` is no sign that the account was deleted.

Read `session.user.id` instead, then match it against the local session list endpoint or fetch the session's metadata directly:

```bash
curl --fail-with-body -sS \
  "https://api.anthropic.com/v1/compliance/apps/sessions/local/clls_01HxKpLmNoPqRsTuVwXyZaBc" \
  -H "x-api-key: $ANTHROPIC_COMPLIANCE_ACCESS_KEY" \
  -H "anthropic-version: 2026-10-21"
```

On those two endpoints, `user.email_address` is `null` when the account has been deleted or the user no longer belongs to an organization your key can read.